**A warning in the worker log and an agent's note that vanished**

An operator of self-hosted Claude Managed Agents (beta) may find that text an agent saved to a memory file is gone after a sync, with only a logged warning as evidence. The `write` or `edit` call had succeeded, and no error went to the agent afterwards. The same file had changed remotely since the previous sync, so the stored version replaced the local one. Re-reading and re-applying restores the change. This is how `EnvironmentWorker` resolves conflicts: in favor of the store.